An operations lead at a property management firm built a library of add-ons for Claude: one for drafting tenant notices, another for summarizing inspections. Few colleagues use them, because they don't know what exists. She maintains a wiki list and links to it in team meetings.

Claude Desktop can raise these items in the conversation. For third-party (3P) deployments, v1.37937.0, released on 2026-08-25, added suggestions in chat for plugins and skills. The suggestions come from the organization's own library, so the notice-drafting skill she published there is the kind of item a colleague can be pointed to while chatting. Since her firm runs a 3P deployment, her part is to keep the plugins and skills in the organization's library and ask IT to update everyone to v1.37937.0 or later.